**A conversation between two engineers about Claude Code and zero data retention**

*Priya:* Someone said Claude Code is "ZDR eligible." Is that a yes for everyone who uses it?

*Tom:* It's eligible, but coverage depends on how you access it. ZDR is zero data retention: prompts and responses aren't stored at rest after the response comes back, apart from what's needed to comply with law or combat misuse. For Claude Code it comes through two separate offerings.

*Priya:* Which two?

*Tom:* One is tied to API keys. If you run Claude Code with pay-as-you-go API keys from a Commercial organization, you're covered when that organization has a Legacy ZDR arrangement for the Claude API.

*Priya:* And the second?

*Tom:* That's for people who use Claude Code through Claude Enterprise. It's called ZDR for Claude Code on Claude Enterprise.

*Priya:* So Enterprise access includes it?

*Tom:* Not by itself. It covers you once Anthropic has enabled it for the organization.

*Priya:* I found a page at code.claude.com/docs/en/zero-data-retention. It talks about disabled features and how to request enablement. I use an API key, so should I follow it?

*Tom:* No. That page is written for Claude Enterprise organizations only. It gives the full details of the Enterprise offering, but it doesn't describe the Legacy ZDR arrangement for the Claude API, and that arrangement is the one that would apply to your key.

*Priya:* How would I learn whether my key's organization has Legacy ZDR?

*Tom:* Check the contract terms, or ask the Anthropic account representative to confirm.